Jorge logs every model change for his agency's internal usage report, yet the log has gaps: a resumed session came back on its earlier model and nothing was recorded. His logger is a Claude Code PreModelSwitch hook, an event in v2.1.251 or later that runs before a switch requested by a user or client is applied. The gaps are expected behavior. Claude Code skips PreModelSwitch hooks when it changes the model on its own initiative, for example during an automatic model fallback or when it restores the model as a session is resumed.

Those self-initiated changes reach only PostModelSwitch hooks, which run after the session's model has changed. To capture them, Jorge registers his logging under PostModelSwitch. The same rule matters for enforcement: a PreModelSwitch hook that blocks a model never gets the chance to refuse a fallback or a restore on resume.